A junior engineer at a university library has a screen of Kubernetes output from a new Claude Enterprise MCP tunnel, deployed with Helm to reach the catalog search server, and can't tell good output from bad. Three signs mark a healthy connection:

* Every gateway pod reads `2/2` in the `READY` column.
* The `tunnel-client` log has `relay authenticated` lines, and those lines list the route names that the library configured.
* The same log contains no `at capacity` line.

`relay authenticated` has a specific meaning: Anthropic accepted the connect token that the deployment presented. If any of the three signs differs, the engineer looks up the case in the guidance for checking an MCP tunnel. When all three match, a tool call through a connector is still needed to prove the domain and certificate.